**What counts as the validator in a feedback loop**

A feedback loop in an Agent Skill on Claude Platform follows the common pattern "run validator → fix errors → repeat", which greatly improves output quality. The validator is whatever the work gets checked against, and it takes one of two forms. Skills with code can use a script, such as `ooxml/scripts/validate.py` for edited document XML. Skills without code can use a reference document, such as `STYLE_GUIDE.md`, which Claude reads and compares with the draft.